A privacy counsel at a travel booking company hears that a product team wants to reuse trip history in a new way. She wonders whether the idea squares with everything the company has publicly promised its customers.

The use-case-triage skill in the privacy-legal plugin of Anthropic's claude-for-legal GitHub repository handles this in Step 4, the privacy policy conflict check. She describes the activity:

```
/privacy-legal:use-case-triage "New feature that uses trip history to suggest destinations"
```

The skill tells Claude to read the `## Privacy policy commitments` section of `~/.claude/plugins/config/claude-for-legal/privacy-legal/CLAUDE.md`, the plugin's configuration file. Claude is then to check the proposed processing activity against every stated commitment, not a sample of them. A direct conflict with any commitment changes the classification to STOP. Like all of the plugin's output, the result is a draft for attorney review.